**The quick first pass: inputs and deferrals**

The quick first pass screens configurations (combinations of Claude model, effort and thinking) in a latency sweep. It uses the subset of eval tasks set in the search's decision rules: stratified, large enough for the chosen percentile, with the hardest tasks kept. If the pass can't hold every configuration, those with the highest measured cost and seconds per task are put off. List price is never the criterion. Each model's default settings stay in, so no model is left out whole.